On Amazon EKS, the sandbox chart for self-hosted Claude Managed Agents has to be stopped from creating its own class when sandboxes use `runc`, the standard container runtime. The operator has already made a Kubernetes RuntimeClass named `runc`, and the chart only needs its name. These lines cover both needs:

```yaml
runtimeClass:
  name: runc
  create: false
```

They belong in `cma-values.yaml`, the sandbox values file, as the `runtimeClass` block.